StockPilot's `forecasting` skill singles out one failure mode in promo forecasts. The agent states the expected lift in prose, for instance "could be ~3×", while the `forecast_qty` it returns is still the un-lifted baseline mean. The words acknowledge the promotion but the quantity ignores it. The skill's instruction for avoiding this is "Anchor the *number*, not just the narrative." The skill belongs to the Code with Claude 2026 workshop on decomposing an inventory-management agent.